**I figured overriding `execute` puts my code in front of everything, approvals included. Is that right?**

No, the SDK's checks come first. For a driver on the beta browser toolset in the Python or TypeScript SDK, a call passes through these stages:

1. The checks you configured: the URL policy, the file policy, and `confirm`.
2. Your code ahead of the parent's `execute` call.
3. The parent's `execute`.
4. Your code after it, which receives the result.

One consequence deserves attention. Code in stage 2 is allowed to change the input, and the SDK doesn't check the changed input a second time. The policies and `confirm` saw the original values, so whatever you substitute goes through without their review.